**Linked billing: which account funds a request**

Linked billing, a beta Claude Platform OAuth feature, lets an app charge Claude API requests to a linked customer's Claude organization. What can pay depends on the organization that is billed. When your app bills a customer, that is the customer's organization. When another company's app bills you, it is your own organization. Credit bought in the Claude Console for the billed organization can pay for these requests, and if that organization has invoiced billing, it receives an invoice for them.